"It never touches disk, so nothing is retained," says a developer pairing on a sourdough-baking helper whose long chats are kept on the server between turns. A colleague filling in the project wiki is about to write that down.

The first half is right and the conclusion is wrong. The helper uses message threads, a Claude Platform beta enabled with the `thread` parameter on the Messages API and the header `message-threads-2026-08-12`. A thread is never written to durable storage. Its contents, meaning the conversation, system prompt and tools, stay in memory, encrypted under a server-managed key, and are deleted no more than 1 hour after the thread's last use. Even so, the feature's zero data retention (ZDR) status is "Not eligible".

The accurate wiki entry therefore records both points: memory only, and not ZDR eligible. Using threads does not affect the use of other ZDR eligible features.